OpenAI Ads Optimizer by Automations.app is a plugin listed in the Claude marketplace on claude.com. It supplies a set of educational skills, made independently by Automations.app, for working with OpenAI ChatGPT Ads. Despite carrying OpenAI's name, the plugin is not affiliated with OpenAI, and OpenAI has not endorsed it. The listing offers an "Add to Claude" option.